The sector-overview skill from Anthropic's anthropics/financial-services repository asks for four items under Market Size & Growth, part of its Market Overview step. It wants the total addressable market (TAM) given with a source, and the historical growth rate expressed as a 5-year CAGR (compound annual growth rate). It also wants a forecast growth rate along with the key assumptions behind it, and a market segmentation by product, geography, end market and customer type.